A breakpoint on per-request content defeats Claude prompt caching. Take a Messages API prompt with static system context in blocks 1 through 5 and a timestamp plus user message in block 6, with `cache_control` on block 6. The hash there includes the timestamp, so it differs on each call. The backward search through blocks 5 to 1 finds nothing, because no entry was ever written at those positions. Every request pays for a new cache write and none gets a read. Moving `cache_control` to block 5 fixes it.